A nonprofit's staff attorney receives a few paragraphs of a new agency notice by email from a board member. He has no paid data service and only wants to know how much the notice matters.

Tier 3 of the `reg-feed-watcher` skill (regulatory-legal plugin, anthropics/claude-for-legal) is manual entry, and it fits this case. When a user pastes regulatory text or a summary rather than invoking a scheduled feed check, the skill tells Claude to treat the pasted content as a single item. Claude skips to Step 2, where the item is assigned a materiality tier according to the user's configured threshold, and records the source as "manual entry."

No feed pull is required, and the path works regardless of subscription status. He pastes the paragraphs and reviews the classification as a draft.